`"no-model"` and `null` mean the same thing in the `model` field of a Claude Enterprise Analytics API cost or usage report grouped by `model`: the row's usage or cost isn't attributed to any model. Code execution and some flat fees are examples. The standard value is `model: null`, but before November 1, 2026 (UTC), some such rows carry `model: "no-model"` instead. Handle the two values identically, and expect that `context_window` may be `null` on these rows as well.